**How to Define a Tool for the Tool Runner in the Anthropic Go SDK (Beta)**

The tool runner (`BetaToolRunner`, in beta) executes the tools that Claude calls. These steps build one such tool, `get_order_status`.

**1. Import two SDK packages.** The SDK itself is package `anthropic`, and the tool helpers are in `toolrunner`.

```go
import (
    "context"
    "fmt"
    "log"

    "github.com/anthropics/anthropic-sdk-go/v2"
    "github.com/anthropics/anthropic-sdk-go/v2/toolrunner"
)
```

**2. Describe the input as a struct.** You do not write the input schema by hand. It is generated from the struct's `jsonschema` tags, while the `json` tag names the field.

```go
type OrderStatusInput struct {
    OrderID string `json:"order_id" jsonschema:"required,description=The order number"`
}
```

**3. Write the handler.** The handler is the function that does the tool's work. It receives a `context.Context` and the input struct, and it returns an `anthropic.BetaToolResultBlockParamContentUnion` and an `error`. For a text result, set `OfText` to a pointer to `anthropic.BetaTextBlockParam` and return `nil` as the error.

```go
func orderStatus(ctx context.Context, input OrderStatusInput) (anthropic.BetaToolResultBlockParamContentUnion, error) {
    return anthropic.BetaToolResultBlockParamContentUnion{
        OfText: &anthropic.BetaTextBlockParam{
            Text: fmt.Sprintf("Order %s has shipped", input.OrderID),
        },
    }, nil
}
```

**4. Construct the tool.** `toolrunner.NewBetaToolFromJSONSchema` takes three arguments in this order: name, description, handler. It returns two values, the tool and an error, so check the error before going on.

```go
orderTool, err := toolrunner.NewBetaToolFromJSONSchema(
    "get_order_status",
    "Get the shipping status of an order",
    orderStatus,
)
if err != nil {
    log.Fatal(err)
}
```

`orderTool` is now ready for the `[]anthropic.BetaTool` slice that `client.Beta.Messages.NewToolRunner` takes as its first argument.